Case-level scores and their transcripts are meant to be browsed in a viewer, where any row leads to the conversation behind it. For an eval of a Claude app made through `/claude-api build-eval`, that viewer is the workflow's deliverable: `report.html` in the flow's directory, `.claude/hillclimb/<flow>/`. A user reviewing results should be pointed there instead of at the raw JSON in `results.jsonl`, which is only an internal detail of the eval.